Marco runs partnerships for a firm that builds add-ons for one particular database product. His best prospects are companies that already use that database, and he needs to reach someone senior enough to approve a partnership. Knowing a company's name is only half of what he is after.

The Apollo.io connector for Claude covers both halves. Its Claude marketplace listing says it can find companies using a specific technology and the senior people who work there. More broadly, it searches Apollo's database for companies by industry, size, technology stack (the set of technologies a company uses), funding, hiring, and headcount growth. Marco can ask Claude for companies that use the database, narrow them by size or industry, and then ask for the senior people at those companies. Among the listed tools are `apollo_search_organizations` and `apollo_search_people`.